**Q: If `web_fetch` is in my `tools` array, every request triggers a fetch, correct?**

No. Adding the web fetch tool to a Claude Messages API request makes fetching possible, and the model decides when to do it. On a supported model such as `claude-opus-5-6`, Claude makes that decision from the prompt and the URLs available in the conversation. A request that points at a specific page, such as "Summarize this article" followed by a link, triggers a fetch. An open-ended question like "What are best practices for REST API design?" is answered directly with no fetch.

When a fetch does happen, the API retrieves the content, and Claude analyzes it and writes a response. That response can include citations, which are optional.